**Our async `fetch_tickets` tool echoes the right job number when it returns, so I skip my usual untrusted-output handling. Any problem with that?**

Yes, put the handling back. With async tools on Claude's Messages API, a late result is the `tool_result` you send after first answering a call with `status: "running"`. It's tool output like any other, even when it repeats the job ID, so treat it as untrusted.

The job ID is a label. Repeating it in each late result can help Claude tell which running call the output belongs to, but it says nothing about the ticket text that follows it. Text from sources outside your control also has to stay out of the call's first running result, which should be short.